**Why a logged telemetry endpoint has no path**

An address such as `"https://collector.example.com"` in Anthropic's Compliance API feed may be shorter than the URL that was registered, because only scheme, host and port are kept and the path is dropped. A parser should still accept a full URL, as older events can hold the whole URL as stored. The value is the `endpoint_url` of the activity logged when an organization registers a telemetry destination, which `GET /v1/compliance/activities` lists as `platform_telemetry_destination_created`.